**Worked example: a software company brings its own staff under Enterprise Frontier Safeguards**

A software company serves Claude to its customers on Claude Platform and offers them Enterprise Frontier Safeguards (EFS), a feature that is in beta and available under the company's agreement with Anthropic. Its engineers also use Claude, so an admin named Priya sets up an internal organization, the separate organization for the staff's own use of Claude. It can get EFS under the same EFS terms.

Priya first looks at the company's organization setup. For a company that serves Claude to customers, the guide "Set up your organization" handles three things: the terms, the bucket, and the workspaces. That work happens once.

She is an admin of the organization that carries customer traffic, and she must also be an admin of every organization that she links to it. In the Verification Portal she selects the customer-traffic organization and follows the steps on the **Enterprise Frontier Safeguards** card under **Programs** to create the internal organization. The link between the two can't be undone. The portal says that it copies zero data retention (ZDR) to the new organization, so she waits until Legacy ZDR is on there, because setting up EFS earlier would stop the copy. Then she sets up EFS in a new workspace of the internal organization.

Her last step is verification. She opens the EFS setup guide and works through its "Check your setup" steps for the internal organization.

Had a change been refused, a control been absent, or an error code come back, she would have turned to the EFS troubleshooting guide for companies that serve Claude to customers, which deals with those three kinds of problem.